As the only DevOps person at a small logistics firm, Rosa doesn't want to watch every release and revert by hand when new containers crash. She is about to launch Claude apps gateway, the private endpoint that connects Claude Code to Amazon Bedrock, on ECS Fargate.

A deployment circuit breaker covers this, because it rolls back a deployment whose tasks keep failing. Anthropic's worked AWS example, which is not a supported production deployment, enables it when creating the service:

```bash
aws ecs create-service --cluster claude-gateway --service-name claude-gateway \
  --task-definition claude-gateway --desired-count 1 --launch-type FARGATE \
  --deployment-configuration "deploymentCircuitBreaker={enable=true,rollback=true}" \
  --health-check-grace-period-seconds 60 \
  --network-configuration "awsvpcConfiguration={subnets=[$(echo $PRIVATE_SUBNETS | tr ' ' ',')],securityGroups=[$GW_SG],assignPublicIp=DISABLED}" \
  --load-balancers "targetGroupArn=$TG_ARN,containerName=gateway,containerPort=8080"
```

The service runs one task in private subnets with no public IP and has a 60-second health check grace period. `$GW_SG` is the gateway's security group, and `$TG_ARN` is the load balancer's target group.